Zoho People appears on the Claude Marketplace as an MCP connector, under the name Zoho People MCP Server. Its listing describes it as a way for AI assistants to access and manage employee and HR data using natural language. The marketplace page carries an "Add to Claude" link, so Claude is one of the assistants that can use it. A person working with the connector states a request in ordinary words, and the assistant interacts with the employee and HR data through the server.